**Blocking users' mods while a company policy mod runs first**

An administrator may want Claude Code to refuse every mod (a plugin that runs code inside Claude Code) that users bring, run the company's policy mod ahead of the built-in guard, and leave settings hooks, status lines and `/goal` working for users. Five keys in managed settings achieve that together: `extraKnownMarketplaces`, `enabledPlugins`, `prependPlugins`, `pluginConfigs` and `disableSideloadFlags`. The guard, listed as `sec-default@builtin`, is a policy mod that ships with Claude Code, and its `allowManagedModsOnly` option does the refusing. The complete `managed-settings.json`:

```json
{
  "extraKnownMarketplaces": {
    "acme-tools": {
      "source": { "source": "directory", "path": "/opt/acme/claude-plugins" }
    }
  },
  "enabledPlugins": { "acme-guard@acme-tools": true },
  "prependPlugins": ["acme-guard@acme-tools", "sec-default@builtin"],
  "pluginConfigs": {
    "cc-plugin-sec-default@builtin": {
      "options": { "allowManagedModsOnly": true }
    }
  },
  "disableSideloadFlags": true
}
```